**When can the `import` block for a Claude Tag channel go away?**

It can go once `terraform apply` has run. Before that, Terraform needs a resource block that reflects the stored settings of the Slack channel or workspace, and you should review those settings. Terraform writes that block for you. In the Claude Tag beta for Claude Enterprise organizations, the full order after adding the `import` block is generate, review, apply, delete. The generating step, which here writes to `channel.tf`, is:

```bash
terraform plan -generate-config-out=channel.tf
```